Seeing an AWS service granted write access, a developer at a parking-reservation app asks whether some other bucket's reports could land in hers. Her Amazon S3 bucket is customer-held storage for Enterprise Frontier Safeguards (EFS) on Claude Platform, and the grant is this bucket policy statement:

```hcl
{
  Sid       = "S3DeliversInventoryReports"
  Effect    = "Allow"
  Principal = { Service = "s3.amazonaws.com" }
  Action    = "s3:PutObject"
  Resource  = ["${local.bucket_arn}/inventory/*", "${local.bucket_arn}/safeguards-data/inventory/*"]
  Condition = {
    StringEquals = {
      "aws:SourceAccount" = local.account_id
      "s3:x-amz-acl"      = "bucket-owner-full-control"
    }
    ArnLike = { "aws:SourceArn" = local.bucket_arn }
  }
}
```

The service gets only `s3:PutObject`, and only in the two folders for S3 Inventory reports, which list stored objects. All three conditions must hold: `aws:SourceAccount` is the bucket's account, `aws:SourceArn` is this bucket, and `s3:x-amz-acl` is `bucket-owner-full-control`. A delivery for another bucket fails the `aws:SourceArn` condition. Anthropic's `maintenance` role reads the delivered reports with `s3:GetObject`.